A portfolio manager in a hurry types only a stock symbol and asks for a one-pager on the company. What happens next is set out in Step 1 of the workflow of the tear-sheet skill, part of S&P Global's partner-built plugin in anthropics/financial-services. A tear sheet is a concise single-company summary, and the skill gathers up to four inputs before producing one.

The first is the company, by name or ticker. With only a ticker, Claude is to resolve the full company name through an initial query, for example with the company info tool. The second is the audience, and because the manager named none, the skill tells Claude to ask. The remaining two are optional: comparable companies the user has in mind, and a page length preference, which overrides the default for that audience.